**I run a Webflow site with content in several locales. Can Claude handle CMS updates in bulk, or is it one item at a time?**

Bulk work is supported. Managing content with Claude is one of the capabilities on Webflow's Claude Marketplace listing, and it covers three actions on CMS content: creating it, editing it, and publishing it. All three can be done in bulk and across locales, so a multi-locale Webflow site does not have to be updated entry by entry.